`organizationInstructions` was added to third-party (3P) deployments in Claude Desktop v1.37937.0 (2026-08-25). It holds organization-wide instructions, up to 3,000 characters, that are appended to Claude's system prompt in Chat, Cowork and Code sessions. The value can be set through device management, a local configuration file or the bootstrap response. These instructions are guidance that the model follows and are not an enforced control.